A backend developer who spends weekends on puzzle-style coding contests dreads handing her work to AI tools, because the hard thinking is the part she loves. Niklas Gustavsson, Spotify's Chief Architect and VP of Engineering, described the same fear in an Office Hours conversation with Boris Cherny, creator of Claude Code at Anthropic. He enjoys the problem-solving part of coding enough to do competitive programming at times in his spare time, and he had asked himself, "am I not going to get that part of the hard mental challenge of solving problems?" He said he turned out to be wrong. In his words, "The thing that I like to do is solving problems," and the way he solves them "turns out to not be the most critical piece for me." He presented this as a personal finding and said people will make the transition in different ways.